The Artifact tool is what Claude uses to read claude.ai artifact links in Claude Code from version 2.1.277. It takes the place of WebFetch for those links. One condition applies: the Artifact tool has to be available. The Claude Code changelog records this as an improvement to artifact link handling.